**SMART Backend Services: the signed JWT assertion**

Backend Services is the SMART on FHIR authorization pattern for automated system-to-system access without user interaction. Its first step is for the client to create a signed JWT (JSON Web Token) assertion. The Python example in `smart-auth.md`, from the fhir-developer skill of Anthropic's Claude for Healthcare plugin, builds five claims and signs them with the private key using RS384:

```python
now = int(time.time())
claims = {
    "iss": CLIENT_ID,
    "sub": CLIENT_ID,
    "aud": TOKEN_ENDPOINT,
    "exp": now + 300,
    "jti": str(uuid.uuid4())
}
assertion = jwt.encode(claims, PRIVATE_KEY, algorithm="RS384")
```